A scientist looking for a high-quality research idea can work from systematic prompts while watching for the common traps of ideation. Those prompts are known as "intuition pumps" in the Bio-Research plugin, part of Anthropic's anthropics/knowledge-work-plugins repository on GitHub. Both the prompts and the traps are set out in a reference file of the plugin's scientific-problem-selection skill, titled "Intuition Pumps for Scientific Problem Ideation".